Finding out where a Claude API application's money goes without measured reports means examining several areas of its request code. On the input side sit the system prompt and tool schemas, pasted-in manuals, the tool set, accumulated loop history, and images or files. Output length, the model and `effort` level, and caching come next. Whether users wait on responses, whether any parameter is billed at a premium, and whether a Managed Agents agent starts dynamic workflow runs complete the picture. Together these areas make up the code-based cost estimate.